**Q: On a collaboration deal where both companies put in IP and both get rights back, I'd expect `ip-clause-review` to ask which direction to look at instead of guessing. Is that how it works?**

That is what the skill instructs. In the ip-legal plugin of anthropics/claude-for-legal, `ip-clause-review` names two cases where the side can be ambiguous: a collaboration agreement where both parties contribute and both receive rights, and a reseller agreement with flow-through IP. When the side is unclear, Claude is told to ask:

> Which side is [company] on for this agreement's IP? Granting rights, receiving rights, or both? If both, I'll review each direction separately.

An answer of "both" means the granting and receiving directions each get their own review.